A biostatistician joining a Phase 2 team late was asked to supply "the numbers part" and wanted to know the headings expected of her. The team was working from FDA-Clinical-Protocol-Template.md, the template in Anthropic's clinical-trial-protocol skill in the anthropics/healthcare repository.

Her work belongs in Section 9, Statistical Considerations, which has four subsections: 9.1 Statistical Hypotheses, 9.2 Sample Size Determination, 9.3 Populations for Analyses, and 9.4 Statistical Analyses. Her calculation of how many participants to enroll goes in 9.2.

Section 9.4 is broken down further. It starts with 9.4.1 General Approach and 9.4.2 Analysis of the Primary Efficacy Endpoint(s), and continues through 9.4.9 Exploratory Analyses. The skill offers interactive sample size calculation, but its README warns that generated protocols do not substitute for professional biostatistician review.